**Mouse wheel scrolling speed across terminals in Claude Code**

Mouse wheel scrolling in Claude Code's fullscreen rendering, a research preview, covers different distances depending on the terminal. The VS Code integrated terminal, among others, sends exactly one scroll event for each physical notch with no multiplier, which can feel slow. Ghostty, and iTerm2 with faster scrolling enabled, amplify wheel events before Claude Code receives them. Claude Code has no way to detect which of the two behaviors your terminal uses. The `CLAUDE_CODE_SCROLL_SPEED` environment variable lets you adjust the distance yourself.